**`audiences` in a `gcp_id_token` entry**

`audiences` is a field of a `gcp_id_token` entry in the secrets file of Claude Code's self-hosted Agent Proxy. That entry has the proxy create a Google Cloud ID token as its own identity and add it to requests to the entry's hosts. For each allowed host, `audiences` can name the only audiences that a token for that host may be for. With none listed, the audience must be the host's own URL.